**What is Clerq MCP? I came across the name while browsing Claude plugins.**

Clerq MCP is a plugin listed in the Claude marketplace on claude.com, and its subject is patent research. The listing's short description reads "AI-powered patent retrieval and analysis capabilities." The longer description adds that the patent retrieval and analysis are semantic and are meant for workflows driven by large language models (LLMs). So the plugin covers two kinds of work, finding patents and analyzing them, and it is designed to be used by an LLM as part of a workflow. The listing carries an "Add to Claude" link.